**Weird one: my TypeScript app streams from Claude, the network cut out halfway, and I got a plain `TypeError`. A colleague's code got an SDK error for the same outage. Why the difference?**

You two are probably streaming in different ways. In the TypeScript Claude SDK, the error for a connection that drops mid-stream depends on how the stream was started:

- With `client.messages.stream()`, the drop surfaces as `AnthropicError`.
- With `stream: true` on the request, it surfaces as the JavaScript runtime's own error, such as `TypeError`.

Your `TypeError` fits the `stream: true` case, and your colleague's error fits `client.messages.stream()`. A check for `APIError` isn't enough on either path, because that class excludes dropped streams. Catch the error that matches your streaming style.